**Q: New to self-hosting Claude Managed Agents. How do I tell the server where to send its model calls, and what are my choices?**

Set `inference.provider`, whose environment variable is `CMA_INFERENCE__PROVIDER`. It accepts five values: `anthropic`, `bedrock`, `vertex`, `foundry`, and `gateway`. Leaving it unset gives you `anthropic`, the default.

`bedrock` targets Amazon Bedrock, `vertex` targets Google Cloud's Agent Platform, `foundry` targets a Foundry resource, and `gateway` sends calls to a model gateway at a URL that you configure. In the server's YAML settings file, choosing Bedrock looks like this:

```yaml
inference:
  provider: bedrock
```

Many other `inference` settings apply only to certain providers. For example, `inference.project_id` is for `vertex` alone. Restart your servers after you edit the file.